During a code review, a Go change might refer to a current Claude model through a typed constant instead of its string id. The reviewer should not assume that the constant is defined, because a release of the Claude API Go SDK may carry `anthropic.ModelClaude*` constants only for previous-generation models. The check to request is a look at the SDK release notes. If the constant is absent, the plain id, such as `"claude-sonnet-5-6"`, works on any SDK version.